**Deck errors that must be corrected before client delivery**

A number that differs between slides, a calculation error, a wrong name, title or date, and data that contradicts the deck's narrative all share one rule in Anthropic's Pitch Agent plugin: each must be fixed before the presentation is delivered to the client. The ib-check-deck skill, found in the anthropics/financial-services GitHub repository, puts these four problem types in the severity level it calls Critical, above the Important and Minor levels.